Hye-jin is preparing a lunchtime demo and wants colleagues to watch an agent change a file and then see it return to normal. File checkpointing in the Claude Agent SDK suits this. With the SDK installed, she saves a script beside a small utility file, `utils.ts`:

```typescript
import { query } from "@anthropic-ai/claude-agent-sdk";
import * as readline from "readline";

async function main() {
  const opts = {
    enableFileCheckpointing: true,
    permissionMode: "acceptEdits" as const,
    extraArgs: { "replay-user-messages": null }
  };
  let sessionId: string | undefined;
  let checkpointId: string | undefined;

  const response = query({ prompt: "Add doc comments to utils.ts", options: opts });

  try {
    for await (const message of response) {
      if (message.type === "user" && message.uuid && !checkpointId) {
        checkpointId = message.uuid;
      }
      if ("session_id" in message) {
        sessionId = message.session_id;
      }
    }
  } catch (error) {
    console.error(`Session ended with an error: ${error}`);
  }

  if (checkpointId && sessionId) {
    const rl = readline.createInterface({ input: process.stdin, output: process.stdout });
    const answer = await new Promise<string>((resolve) => {
      rl.question("Rewind to remove the doc comments? (y/n): ", resolve);
    });
    rl.close();

    if (answer.toLowerCase() === "y") {
      const rewindQuery = query({ prompt: "", options: { ...opts, resume: sessionId } });
      for await (const msg of rewindQuery) {
        await rewindQuery.rewindFiles(checkpointId);
        break;
      }
    }
  }
}

main();
```

She runs it from the same directory as the utility file:

```bash
npx tsx try_checkpointing.ts
```

A Python version working on `utils.py` is started with `python try_checkpointing.py`, also from the utility file's directory. Opening the utility file in an editor before running shows it update in real time as the doc comments arrive, then revert to the original when she chooses to rewind.